An operations director at a health insurer wants her clinical reviewers to spend their time on complex cases. Much of their day goes to routine requests from providers asking the plan to approve a service in advance, known as prior authorization (PA). She wonders whether software could prepare those reviews.

The Prior Authorization Review Skill in Anthropic's GitHub repository anthropics/healthcare is a Claude Code skill built for this work. It targets health insurance payer organizations: Medicare Advantage, Commercial and Medicaid MCOs. It processes incoming PA requests, validates medical necessity against coverage policies and generates proposed decisions with documentation.

Its output is a draft recommendation only. Appropriate professionals must review and confirm each recommendation before it becomes final, and her organization remains fully responsible for all final authorization decisions. In default mode the skill recommends APPROVE or PEND, never DENY, and that logic is configurable in `rubric.md`.